Having been in the research preview doesn't mean that a Claude Enterprise organization can use MCP tunnels today, since that earlier access doesn't carry over. To find out where the organization stands, open the old tunnel under **Organization settings > Tunnels**. An organization with access sees a **Beta** badge or a **Beta token** on that page. One that sees neither has to ask its Anthropic account team for access before it migrates.